# Worked example: a weather tool request to Claude on Amazon Bedrock

A developer with AWS credentials wants to call Claude's Messages API through Amazon Bedrock. The request should give the model a date, use adaptive thinking and offer one tool that takes a city. The shapes follow the Bedrock example in the beta API reference, with the tool named `get_weather`.

```bash
curl https://bedrock-mantle.$AWS_REGION.api.aws/anthropic/v1/messages \
    -H 'Content-Type: application/json' \
    -H 'anthropic-version: 2026-10-21' \
    --aws-sigv4 "aws:amz:$AWS_REGION:bedrock-mantle" \
    --user "$AWS_ACCESS_KEY_ID:$AWS_SECRET_ACCESS_KEY" \
    -H "x-amz-security-token: $AWS_SESSION_TOKEN" \
    --max-time 600 \
    -d '{
      "max_tokens": 1024,
      "messages": [{"content": "What is the weather in San Francisco, CA?", "role": "user"}],
      "model": "anthropic.claude-opus-5-5",
      "stream": false,
      "system": [{"text": "Today'\''s date is 2024-06-01.", "type": "text"}],
      "thinking": {"type": "adaptive"},
      "tools": [{
        "name": "get_weather",
        "input_schema": {
          "type": "object",
          "properties": {
            "location": {"description": "The city and state, e.g. San Francisco, CA", "type": "string"},
            "unit": {"description": "Unit for the output - one of (celsius, fahrenheit)", "type": "string"}
          },
          "required": ["location"]
        }
      }]
    }'
```

**Parts specific to Bedrock.** The host is `bedrock-mantle.$AWS_REGION.api.aws` and the path is `/anthropic/v1/messages`. No Anthropic API key is sent. Curl signs the request with AWS SigV4 from the access key ID and secret access key, and the session token travels in `x-amz-security-token`. The model ID gains the prefix `anthropic.`, so the Claude API's `claude-opus-5-5` becomes `anthropic.claude-opus-5-5`.

**Parts written as on the Claude API.** The date is a text block in the top-level `system` array, outside `messages`. Setting the `type` of `thinking` to `"adaptive"` selects adaptive thinking. The tool's `input_schema` is an object schema in which each property has a `type` and a `description`. Only `location` is listed in `required`, which leaves `unit` optional.